At a logistics firm, an IT administrator named Tomás already keeps staff sorted into teams in the company's identity provider. The firm is on a Claude Enterprise plan, and he wonders whether giving teams different Claude Code configurations means rebuilding every team list by hand.

It doesn't have to. Group-based Claude Code settings, which let Enterprise Owners give each group its own server-managed settings, draw on groups from one of two places. Groups can come from the organization's identity provider through SCIM, or they can be created in the admin console. Tomás can bring the existing teams over through SCIM. Where the identity provider has no suitable group, for example a set of warehouse-software developers drawn from several departments, the admin console is the place to create one.